**When no check follows from the policy itself**

A GitHub pull request aimed at a non-default branch may correctly show no approval check. That outcome is expected when the Claude Approvals policy is in observe mode, with one exception: a pull request that changes a policy file or a classifier file. A second case applies to enforced policies. If none of the changed files falls under any rule in the policy, the **Claude Approvals** check, which lists outstanding approvers, can be absent too.